The Cyber Verification Program must be on for the project when it's used with the beta Enterprise Frontier Safeguards (EFS) on Claude Models on Google Cloud (Google managed). This is in addition to setting up buckets and opting the project in to EFS. Requests that EFS covers then get program access once encrypted copies of their prompts and responses go to the organization's buckets.